Before wiring Claude into an audiobook-drafting pipeline, a developer wants a throwaway script of a few lines. It should confirm that a reply arrives in pieces and name each piece, without displaying any story text.

The shortest fit in the Anthropic Python SDK is the low-level streaming form: call `client.messages.create()` with `stream=True` and iterate directly over the result, which is the raw event iterator.

```python
for event in client.messages.create(
    model="claude-opus-5-6",
    max_tokens=64000,
    messages=[{"role": "user", "content": "Write a story"}],
    stream=True,
):
    print(event.type)
```

Every pass through the loop prints the type of one raw event, with names such as `content_block_start` and `content_block_delta`. The SDK does not accumulate a final message in this form, which costs a throwaway check nothing. For the real pipeline, `client.messages.stream()` is the recommended helper, since it accumulates state and exposes `text_stream` and `get_final_message()`.